Start with the worker host's logs when a self-hosted Claude Managed Agents session sits in a `requires_action` idle with nothing to answer. The worker has failed its claimed work item, usually on a memory-store mount error that is recorded only on that host. Repair the host first, then re-queue the work by sending the session one event through the TypeScript SDK:

```ts
await client.beta.sessions.events.send(session.id, {
  events: [{ type: 'user.interrupt' }],
})
```

The event that does the re-queuing is `user.interrupt`.